**Is the old `docker-compose` binary enough for self-hosted Claude Managed Agents?**

A machine that has only the older, hyphenated `docker-compose` command is not ready yet. It needs the latest version of Docker Engine and the Compose plugin, invoked as `docker compose`. The same machine also needs `openssl` and the `ant` CLI. Beyond tooling, you need the release archive and a Claude API key from the Claude Console for the server's model calls. With all of these, the machine meets the software and credential prerequisites of the self-hosted Claude Managed Agents Compose quickstart.